If a plant's word is "traveler," its nonconformance report will use the word traveler. The vocabulary comes from the `## Plant context` block, which also holds the plant's sites, standards and template location; the template itself is captured when `onboarding` runs. The form used is the controlled template of the plant or the customer, with the house style ruled out. These rules belong to the `ncr-writeup` skill in Claude for Manufacturing, a plugin from Anthropic.